An on-call engineer named Tomasz keeps a timeline of long jobs that his team runs as Claude API sessions. People paste notes into a chat channel when a run begins, goes quiet, gets pushed back or ends, and the notes are often missing.

He can feed the timeline from the Claude API's beta webhooks, which define four session status event data types, one for each of those moments. `BetaWebhookSessionStatusRunStartedEventData` covers a run starting, `BetaWebhookSessionStatusIdledEventData` the idled status, `BetaWebhookSessionStatusRescheduledEventData` rescheduling, and `BetaWebhookSessionStatusTerminatedEventData` termination.

One naming detail matters when he writes the handler: `BetaWebhookSessionStatusIdledEventData` and `BetaWebhookSessionIdledEventData` are two separate types, and only the first belongs to the status group of four. For matching an entry to its session, `session_id` is the field to use, because `id` is deprecated.